In a test suite for a pharmacy chain's shelf-label generator, one assertion is flaky: it expects "executing" to be the very next signal after the agent sets up a bulk job, and within a moment.

Neither expectation is promised for dynamic workflow runs, the bulk jobs of Claude Managed Agents (beta). `workflow_run.created` announces that a run exists, and a status event follows it. Execution is signalled separately by `workflow_run.status_running`, sent when the run starts to execute, and that can be a while after creation. The order can differ too: a run that is idle (paused) from the start might get `workflow_run.status_idle` before any `workflow_run.status_running`.

The test and the production handler should treat a newly created run as not yet executing, accept `workflow_run.status_idle` as a valid first status, and mark execution only when `workflow_run.status_running` arrives for that `workflow_run_id`.